**Egress allowlisting against prompt injection**

Egress allowlisting is the control that Anthropic Deputy CISO Jason Clinton calls the strongest one against prompt injection, an attack in which instructions hidden in content an agent reads make it follow the attacker instead of the user. In "Zero risk isn't the job: a CISO's guide to agentic AI," he says all traffic leaving an agent's execution environment should pass through a proxy that the environment cannot reconfigure or bypass, and only destinations the organization chose should be reachable. His reasoning is that an attacker who compromises the agent still has to get data out, and then has no attacker-controlled place to send it.